Among the companies profiled in Anthropic's customer Q&As is a North American software startup whose AI platform was made for one field, finance. That company is Rogo. Anthropic lists it as a user of the Claude Platform, and the interview with its Head of Product, Strib Walker, covers what makes financial AI different, how the company evaluates models, and where its work is headed.